At an agency with several client projects, operations lead Mei labels each Claude key by typing a project name into a shared note. The note has gone stale, and she wants to see which workspace a given key is actually tied to.

Anthropic's Admin API endpoint Retrieve API Key returns a `scope` field she can read for this. Mei calls `GET /v1/organizations/api_keys/{api_key_id}` with an Admin API key, which the endpoint requires, and inspects the `APIKey` object. In the example response, `scope` is an object that names a kind of scope and a workspace:

```json
{
  "scope": {
    "type": "workspace",
    "workspace_id": "wrkspc_01AbCdEfGhJkLmNpQrStUvWx"
  }
}
```

Here `type` is `workspace`, and `workspace_id` holds an ID beginning with `wrkspc_`. Her script reads the nested `scope.workspace_id`, since the example response has no top-level workspace field.